The fine-grained tool streaming feature of the Claude API delivers a tool's input in fragments, with no server-side buffering or JSON validation, and its HIPAA status is Eligible. That status applies to the `/v1/messages` endpoint. An application that needs HIPAA readiness can therefore set `eager_input_streaming` to `true` on a user-defined tool, enable streaming on the request, and send it to `/v1/messages`.